**`CLAUDE_CODE_DISABLE_IN_PROCESS_SHELL_READS`**

`CLAUDE_CODE_DISABLE_IN_PROCESS_SHELL_READS` determines where Claude Code runs read-only Bash commands on Windows. With this environment variable set to `1`, those commands run in Git Bash rather than inside Claude Code. It requires Claude Code v2.1.333 or later. In Windows PowerShell, assign it before launching `claude` to apply it to that terminal session:

```powershell
$env:CLAUDE_CODE_DISABLE_IN_PROCESS_SHELL_READS = "1"
claude
```